The `retired_keys` and `retired_buckets` entries in a Google Cloud project's data controls record which old resources Enterprise Frontier Safeguards (EFS, in beta on Agent Platform) has finished using for new data. A replaced Cloud KMS key or Cloud Storage bucket is not moved there until EFS has stopped using it for new data. Once it is listed, the `expires_at` time shown for it is the point up to which the customer must keep it working, with the granted access intact.